When a chat file was created, what it is called and where it is attached can all be read from one metadata object in the Claude Compliance API. The creation time is a date-time string in `created_at`, and the display name is in `filename` (null when unset). Attachments appear in `claude_chat_ids` and `message_ids`, the file's ID in `id`, and the remaining fields are `md5`, `mime_type`, `size_bytes` and `purview_sensitivity_labels`. The object that carries all of them is named `FileRetrieveResponse`.